Numbers have to appear in a grades 6–8 student's claims and Claim-Evidence-Reasoning (CER) writing whenever the data is quantitative. Qualitative description alone falls short in that case. The requirement is the quantitative reasoning non-negotiable for this grade band in `references/science.md`, which the `k12-lesson-plan-creation` skill in Anthropic's k12-teacher-skills repository loads when the subject is science.